**Debugging a 400 after adding an effort change**

When a Claude API request starts failing with a 400 right after an empty `system` message with `output_config.effort` was added, three questions cover the documented causes. Was the `mid-conversation-output-config-2026-07-01` beta header sent? Does the model support effort changes inside `messages`, which Claude Fable 5 does not? Is thinking turned off on Claude Sonnet 5.5, Claude Haiku 5.5 or Claude Opus 5? A missing header, an unsupported model or switched-off thinking on those three models each blocks per-message effort, which is a beta feature.